**We need a backend job that pulls reporting data from our own Zoom account, with nobody clicking an authorize button. What fits?**

A Server-to-Server OAuth app fits. This Zoom Marketplace app type provides backend automation without user authorization, requires no user interaction, and accesses your own account's data. The App Types reference in the partner-built Zoom plugin for Claude says it is best for automation, reporting and integrations, which covers the job you describe. It can also include webhooks and WebSockets, so if the job later needs to receive Zoom events as well as call APIs, the same app type still applies.